**If the data can't answer something, wouldn't putting a zero be safer than leaving a hole in the report?**

Anthropic's Claude for Manufacturing plugin takes the opposite view. Its shared file `absent-is-not-zero.md` tells the plugin's skills that when something genuinely cannot be determined, they should say that and stop. The file puts it this way: "A named gap is useful; a fabricated zero is worse than silence." A named gap is a plain statement of what could not be seen or worked out. A made-up zero does more harm because it gets acted on, and the file notes that these outputs go to customers, auditors and quality managers.